Trend Analysis and Insights and Observations are two parts of a report from the `performance-report` skill in Anthropic's Marketing plugin. Trend Analysis covers the week-over-week or month-over-month trend, notable inflection points and what caused them, seasonal or cyclical patterns, and comparison to benchmarks or targets. Insights and Observations covers patterns not obvious from the metrics alone, audience behavior, content or creative themes that resonated, and external factors such as seasonality, news and competitive moves.